**Specifying a task budget helper with assertions (Python)**

An agent that compacts its own history needs a small function that builds `output_config` for each Claude API call. The function below targets task budgets (beta, header `task-budgets-2026-03-13`) on a supported model such as `claude-opus-5-6`. A task budget is an advisory token count for a full agentic loop, and `effort` controls how thoroughly Claude reasons about each step. Both are keys of the same `output_config` object.

```python
def build_output_config(tokens_spent_so_far):
    return {
        "effort": "high",
        "task_budget": {
            "type": "tokens",
            "total": 128000,
            "remaining": 128000 - tokens_spent_so_far,
        },
    }

# 1. The compacting request: 45,000 tokens of messages were removed.
spent = 45000
compacting = build_output_config(spent)
assert compacting["task_budget"]["remaining"] == 83000

# 2. The next request only appends a tool result: same value, still sent.
assert build_output_config(spent) == compacting

# 3. A second compaction removes 30,000 more tokens of messages.
spent += 30000
assert build_output_config(spent)["task_budget"]["remaining"] == 53000
```

The first assertion fixes the formula: `remaining` equals `total` minus the usage of all messages removed so far. The client owns that running figure, because API responses do not report a remaining budget.

The second assertion guards against two errors. One is dropping `remaining` once the compacting request has gone out, when it belongs on every request from then on. The other is lowering it call by call. Between compactions the server already deducts what Claude generates and the content it has not yet seen, such as a new tool result, so the client has nothing to subtract.

The third shows the only event that moves the number: the client replacing history again.